An open-source charting library uses an agent to produce one pull request per dependency upgrade. The maintainer wrote a loop that inspects the result, spots a missing changelog entry, and messages the agent to try again.

Claude Managed Agents runs that loop itself. When a session's job is one checkable deliverable, such as an artifact, a report or a PR, the default kickoff is a `user.define_outcome` event in place of `user.message`. The event carries a rubric, a set of criteria that you write. The harness grades each iteration against it, and the agent revises until it passes. In TypeScript:

```typescript
await client.beta.sessions.events.send(session.id, {
  events: [
    {
      type: "user.define_outcome",
      description: "Prepare the dependency upgrade PR",
      rubric: { type: "text", content: "- The changelog has an entry for the upgrade" },
    },
  ],
});
```

Send this event or a `user.message` as the kickoff, never both.